**`SystemMessageParam.Content` versus `BetaSystemMessageParam.Content` in Go v2 (Claude API)**

`SystemMessageParam.Content` is a `[]TextBlockParam` in the Go SDK v2 (API version `2026-10-21`). Its beta counterpart, `BetaSystemMessageParam.Content`, is a `[]BetaSystemMessageParamContentUnion`, a type that can hold `text`, `tool_addition`, and `tool_removal` blocks. `NewBetaSystemMessage` expects blocks of that same union type, which changes how a beta system text block is written:

```go
// v1
anthropic.NewBetaTextBlock("Be brief.")

// v2
anthropic.BetaSystemMessageParamContentUnion{OfText: &anthropic.BetaTextBlockParam{Text: "Be brief."}}
```